Two colleagues at an events company split a video project. Lena handles the React screens and Omar handles the server side of letting users in. Each wants an official Zoom example for their half.

The framework-integrations guide in the Zoom plugin for Claude (anthropics/knowledge-work-plugins) includes one for each in its list of official Zoom Video SDK sample repositories. For the UI Toolkit with React, it names `videosdk-zoom-ui-toolkit-react-sample`, on branch `main`, at https://github.com/zoom/videosdk-zoom-ui-toolkit-react-sample. For the Auth Endpoint, it names `videosdk-auth-endpoint-sample`, also on `main`, at https://github.com/zoom/videosdk-auth-endpoint-sample.

Lena should note that the UI Toolkit sample is a different repository from `videosdk-react`, which the guide lists separately as the React sample.